A hobbyist wants Claude Opus 5.6 to write a compiler for an invented programming language: lexer, parser, type checker and code generator. She fears that a job spanning many sessions will lose its thread, and considers demanding everything in one enormous pass.

The project suits the long-horizon state tracking of Claude's latest models, Claude Opus 5.6 among them. They keep their bearings over extended sessions through incremental progress, moving a few things forward steadily instead of attempting the whole job at once. The ability shows most across multiple context windows or task iterations.

So the work can run as a cycle: Claude advances part of the compiler, saves its state, and picks up in a fresh context window. If her harness compacts context or allows saving to external files, the prompt should mention it, since Claude might otherwise sometimes wind down near the context limit.